**Q: I denied `Read(//etc/**)` in Claude Desktop. That folder is now sealed off from Claude completely, correct?**

No, shell commands don't fully follow file-path rules. `disabledBuiltinTools` (an array of objects, for third-party deployments since 1.2581.0) blocks built-in tools by name or by permission rule:

```json
{ "disabledBuiltinTools": [{ "tool": "Read(//etc/**)" }] }
```

Full paths begin with `//`, while a relative rule reaches only a Code project folder. `Bash(…)` rules work only in Code and don't cover `PowerShell`. Command rules are not a security boundary. The only thing that hides a denied folder from the shell is Code's sandbox (`allowedWorkspaceFolders`), and for that you need to deny the full path.